**How to write a Claude API tool definition by hand**

Start from the three fields that every user-defined tool in the Claude API must have. A user-defined tool is a function that your own code runs when Claude asks for it, and the API learns about it through a `name`, a `description` and an `input_schema`. The last of these is a JSON Schema for the tool's inputs.

1. **Name the tool for what it does.** Names such as `get_weather`, `search_database` and `send_email` are clear and descriptive.
2. **Write a detailed description.** Claude reads this text to decide when to use the tool, so the description directly influences whether a call happens.
3. **Describe every property.** An example inside the description, such as "San Francisco, CA", shows the format you expect.
4. **Use `enum` for closed sets.** A temperature unit has two allowed values here, so the schema lists both.
5. **Keep `required` short.** Put in it only the parameters that are truly required, and make the rest optional with defaults.

A typical definition looks like this:

```json
{
  "name": "get_weather",
  "description": "Get current weather for a location",
  "input_schema": {
    "type": "object",
    "properties": {
      "location": {
        "type": "string",
        "description": "City and state, e.g., San Francisco, CA"
      },
      "unit": {
        "type": "string",
        "enum": ["celsius", "fahrenheit"],
        "description": "Temperature unit"
      }
    },
    "required": ["location"]
  }
}
```

A weather lookup cannot proceed without a place, which is why `location` appears in `required`. The `unit` parameter stays out of that list: it is optional, limited to `celsius` or `fahrenheit`, and should have a default for calls that omit it.